Before printing or building an object designed with Claude, a person can interact with it under simulated physics to get a sense of its likely behavior. The view for this is called Try it, and it comes with new designs in Claude 3D Builds, a beta feature for Pro, Max, and Ultra plans. Results there are only estimates: passing the simulation does not rule out failure, so have a qualified person review any design whose failure could injure someone.